A QA tester for a virtual-events company is checking an iPhone app that hosts long video sessions. She finds the line where the app obtains its credential for joining and asks the developers what happens once that credential runs out.

The Zoom plugin for Claude, found in anthropics/knowledge-work-plugins, addresses this in the notes to its iOS Session Join Pattern for the Zoom Video SDK: "Keep token expiry handling (refresh/rejoin) explicit." The token is the value that the Swift example fetches before joining and later passes to `videoSDK.joinSession`:

```swift
let token = try await tokenClient.fetchVideoToken(sessionName: sessionName, userName: userName)
```

The example function fetches a token once and contains no code for expiry. An app that follows the note therefore spells out that handling itself, covering the two responses the note names, refresh and rejoin.